A clinical-operations lead expects a forecast report to have a chapter on every interesting topic and is surprised that the plan is short. In Anthropic's Clinical Trial Forecast skill, the forecast_scope.md prompt limits the report to 4-7 analytical sections, listed under `report` in project.json. Each section has three parts: an `id` in snake_case, a `title` and a `question`.

The plan is short because of what sections are for. They are the questions that the simulation model's parameters rest on, written so that the research loop can fill them in. Claude is told to adapt the sections to the particular trial and not to add a section the model would not use. A topic that interests her but feeds no parameter therefore doesn't get its own section.